Two routes lead to a private internal system in Claude Managed Agents (beta), depending on how the agent talks to it. If bash, file, or worker-served custom tools make the call, a self-hosted sandbox runs them within your network. If the system sits behind a private MCP server, the connection comes from Anthropic and not from your worker program, so it needs an MCP tunnel. That research preview feature requires an access request, is offered only on the Claude API, and works with both environment types.